**`base64` as the replacement for `url`**

`base64` is the source type to choose in place of `url` when a user message to a self-hosted Claude Managed Agents session carries an image or a document. Documents have a second alternative, the `text` source. The substitution matters because `url` loads under one condition only: the server calls the Claude API and no model gateway is involved. In any other setup the model is given the URL and nothing more.